# Review: a sandboxed launcher rollout for Claude Desktop on macOS

The change under review sets up Code sessions in Claude Desktop on 3P to start through a corporate launcher, the organization's program for starting Claude Code. The launcher uses a `sandbox-exec` profile and sets a token for an HTTPS gateway. These are the proposed additions to the device's Claude Code managed settings:

```json
{
  "apiKeyHelper": "get-token",
  "sandbox": { "enabled": false }
}
```

**Comment 1, `apiKeyHelper`.** The value needs to be the command's full path, not a bare name. Confirm that the command prints a fresh token and nothing else, and that it never prompts. Token renewal also needs `CLAUDE_CODE_LAUNCHER_RUNS_API_KEY_HELPER=1` exported in the launcher, and Claude Desktop 18.35363.0 or later. Set permissions so that nobody but root can change the command's file, the settings file, or the folders that hold them.

**Comment 2, `sandbox`.** This line is correct for a launcher with its own sandbox, since shell commands can otherwise fail with `sandbox_apply: Operation not permitted`. Record the consequence in the rollout plan: your sandbox becomes the only thing that confines shell commands, and the setting applies to every Claude Code session on the device. Any session that starts without the launcher has no sandbox.

**Comment 3, missing from the change.** Claude Desktop runs some of Claude's tools itself, outside the launcher and your sandbox, and nothing here turns them off. Add these names to `disabledBuiltinTools`:

* `mcp__Claude_Browser__preview_start` and `mcp__terminal`, for the Browser pane's development server and the Terminal pane's tools
* `mcp__ccd_pr` and `mcp__ccd_host`, for the pull request tools and the tools that act on the Mac, such as showing a file in Finder